Before any approval, the payroll-prep skill in Anthropic's small-business plugin has Claude present a run sheet, a layout of the proposed payroll. It goes person by person, listing hours by type, gross pay and every anomaly flag attached to the person it belongs to. Totals come after: total hours, total gross, employer taxes and contributions if available, total cash needed, and the pay date.